Taking the toil out of science, so researchers can spend their time on work that only they can do, is the stated aim behind Anthropic's app for scientists. A researcher uses natural language with Claude to plan the research, run the analysis and explain the results. The app is called Claude Science. Anthropic calls it an "AI daily driver" and presents it as an agentic research app for the digital workflows central to scientific progress.